**Second round of compaction: I kept the old summary block and the new one for extra context. Rejected. What else trips a 400 here?**

A request may carry only one `compaction` block, so send the newest. In on-demand compaction (Claude API beta `compact-2026-09-04`), the new block already summarizes the old summary and everything after it.

Two other cases to know:

- The last `assistant` turn ends in a tool call that has no result yet. Send that turn's tool results first, then compact.
- On a model with preserved thinking, the message says a thinking block is `bound to a different conversation`. A thinking block in the compaction request failed the prefix check. Handle that error in your code, then compact.